When a developer wants one model call to draft an answer, another model call to critique it, and the cycle to run again using that critique, the matching pattern is called evaluator-optimizer. Generation and evaluation happen in separate LLM calls, connected by a feedback loop. Anthropic's Claude Cookbook lists this design among its agent patterns, in a Python recipe dated December 19, 2024.